The diagnosis header's pattern word is an unreliable identifier for one cause of preserved-thinking breaks on the Claude API: summary-plus-tail compaction, where older turns become a summary and the newest turns are resent unchanged. The word varies with how much history was removed. A single code path can yield `tail_kept` on one conversation, `compaction_summary` on another, and `unknown` with `kind=blocks_replaced` on a third. Identify this cause from the kind, `blocks_removed` or `blocks_replaced`, read together with the attribution lines that `prefix_diff.py` prints.